`billing_policy` is the Claude API request body field that decides who pays under Linked billing, the beta feature for charging usage to a customer's own Claude organization. Setting its `bill_to` to `user_profile` makes the linked customer pay. The developer pays when `bill_to` is `self`, and also when the body has no `billing_policy`. Requests that send the field need the beta header `user-profiles-billing-2026-10-01`. This body fragment bills the customer:

```json
{
  "billing_policy": { "bill_to": "user_profile" }
}
```